**Returning memory failures as strings**

A failed memory operation can be reported as ordinary result text instead of an exception. An unrecognized command and any exception thrown during an operation both come back as text beginning with `Error:`, as in the end of this Python `handle` method:

```python
        return f"Error: unknown command '{cmd}'"
    except Exception as e:
        return f"Error: {e}"
```

Text replacement follows suit: if `old_str` is not found, or matches several places, `str_replace` answers with an error string, and for multiple matches it asks for a more specific string. This is how the Claude Cookbook's sample handler for the Claude API's `memory_20250818` tool behaves.